# Worked example: one checkout error through the Sentry autofix code

This example follows a single error through the Sentry autofix quickstart, a Claude Managed Agents project in `anthropics/claude-quickstarts`, and names the file responsible at each step.

The error starts in `demo-app/`, the buggy checkout service supplied for trying the fixer. A cart with no coupon code produces a 500. The service is instrumented with `@sentry/node`, and the error lands in Sentry as a new issue.

The host receives the webhook in `src/app.ts`. That route checks the signature, applies its filtering and returns 202. Signature handling and the parsing of the payload are implemented in `src/sentry.ts`.

Next, `src/fixer.ts` starts a session for the issue, since the design is one session per issue. Inside it the agent reads the stack trace through the Sentry MCP server, reproduces the bug with a failing test in a clone of the repository, and fixes it. The same file contains the event loop, the startup checks, and the handler for `open_pull_request`, a custom tool that the host answers with its own GitHub token. Creating the pull request is the job of `src/github.ts`, which also holds the branch protection check. The resulting pull request carries a line such as `Fixes SHOP-1A`.

One configuration change breaks this path. Suppose a tool's permission has drifted to `always_ask`, the setting that waits for a person's approval. A webhook began the session, so there is nobody to respond. The session parks at that point, and the pull request never opens.